Owner, date, deliverable and source are the four details recorded when a single commitment is logged in Unpaid Intern, a plugin on the Claude marketplace. The listing's wording is "Log one commitment with owner, date, deliverable, and source," and the command it attaches to that description is `/capture`.